Subagents in Claude Code are agents that run in parallel with the main agent. Each works in a context window that is completely separate from the main agent's. A context window is the finite space that holds Claude's working memory, including files read, tool calls and their results. Because of the separation, the work a subagent performs fills its own window instead of the primary one.